Wanting every bulk job capped at a fixed number of minutes, a PHP developer at a landscaping-proposal service reaches for a server-side time limit. His monitoring also treats anything running past the default limit as stuck.

Neither idea fits the Message Batches API with Resumable Messages, a Claude API beta (header `resumption-2026-10-08`) that continues paused turns from a token. A batch request can't set `server_timeout_minutes`, which is spelled `serverTimeoutMinutes` in PHP and Java and `ServerTimeoutMinutes` in C# and Go. At the default server timeout, the request might keep running instead of stopping, so a stop at that point can't be counted on.

He should leave the field out of `params` and drop the alert. If a proposal does pause, it needs no special treatment: `resumption` appears in `stopDetails` with `type` `available`, and its `token` goes back in a new batch.